Debugging a Claude API call that completed successfully yet came back blank, or broke off in the middle, should include one possible cause: a check declined the request. Such checks run on what is sent and on what is generated, and they are called safety classifiers. The response they leave behind is a refusal, and its `stop_reason` field holds the value `refusal`.